When one built-in tool of a Claude Managed Agents agent needs different treatment from the rest, you add an object for it to the `configs` array of the `agent_toolset_20260401` toolset. The object picks its tool with `name` and can carry `type`, an `enabled` boolean and a `permission_policy`. For example, this override switches off URL fetching:

```json
{ "name": "web_fetch", "enabled": false }
```

The two web tools, `web_fetch` and `web_search`, take web settings in the same object alongside those common fields.